**Q: I've run a team for years, and we have lots of small repeating chores that were never worth buying or building software for. Am I right that Claude Cowork is meant to cover that sort of thing?**

Yes, that matches how Anthropic describes it. The Claude Cowork product guide says that recurring work "that never justified its own tool" happens in the background with Claude Cowork. It names four examples: Friday updates, Monday catch-ups, meeting prep and inbox triage. Anthropic presents this as part of the shift that comes once Claude Cowork is reading your folders and connected to your apps, so those connections are the starting point for handing off such chores.